A portfolio manager keeps separate groups of companies to follow, one for holdings and one for candidates, and the groups change often. She wants to know whether the Quartr plugin in the Claude marketplace has tools for keeping such lists. It lists seven watchlist tools, a watchlist being a list of things to keep an eye on:

```
list_watchlists
get_watchlist
create_watchlist
rename_watchlist
delete_watchlist
add_to_watchlist
remove_from_watchlist
```

By their names, two tools are for viewing (`list_watchlists` and `get_watchlist`), three act on a whole watchlist (`create_watchlist`, `rename_watchlist` and `delete_watchlist`), and two change a watchlist's contents (`add_to_watchlist` and `remove_from_watchlist`). When a candidate becomes a holding, the last two are the names that match the move.